**I'm writing a small HTTP wrapper for the Claude Tag API. What base URL and headers should it set?**

Every path starts with `https://api.anthropic.com/v1/organizations/claude_tag`. Requests send `x-api-key`, `anthropic-version: 2026-10-21` and `anthropic-beta: experimental-claude-tag-2026-10-21`, and those with a body add `content-type: application/json`. Listing bundles, for example, has no body:

```bash
curl "https://api.anthropic.com/v1/organizations/claude_tag/bundles" \
  -H "x-api-key: $ANTHROPIC_API_KEY" \
  -H "anthropic-version: 2026-10-21" \
  -H "anthropic-beta: experimental-claude-tag-2026-10-21"
```

The API is in beta for organizations on a Claude Enterprise plan, and every endpoint returns `404` without the `anthropic-beta` header. Only the organization's primary owner can create the key. It needs the `read:claude_tag` scope for `GET` and `write:claude_tag` for `POST` and `DELETE`.